**Q: How do I run the drafting command in the legal-clinic plugin? Do I just type the document name after it?**

Yes, that's how it works. In the legal-clinic plugin from Anthropic's claude-for-legal repository, the draft skill takes the document type as its argument. For a tenant's answer in an eviction case, or a declaration in an asylum case, the commands are:

```
/legal-clinic:draft eviction-answer
```

```
/legal-clinic:draft asylum-declaration
```

The skill's argument hint lists `demand-letter` as a third example, next to `eviction-answer` and `asylum-declaration`. Claude then matches the type you name against the clinic's template set.